**Showing elapsed time to every agent without breaking prompt caching**

Letting each agent on a team know how long a task has run takes no feature beyond Claude's Messages API. A brief marker like `[elapsed 252s]` is added at the tail of the latest user message ahead of every call: after the task prompt at first, and after the tool results from then on. The number comes from a single stopwatch begun at the start of the task. This cache-safe technique is the shared team clock of the Claude Cookbook's Python recipe "Multi-agent teams under latency pressure and budgets", where a lead agent and its helpers all read it.